**Worked example: m5-onboard on a bare Windows laptop**

Suppose a Windows 11 laptop has no Python, no `git` and no esptool, and its owner wants to provision a Cardputer-Adv with the cwc-makers plugin's m5-onboard skill.

**Getting the code.** Missing `git` is not a blocker. When `git --version` fails, the `/maker-setup` command downloads the GitHub tarball with `curl` and `tar`, both pre-installed on Windows 10+ as well as on macOS and Linux.

**Getting Python.** An interpreter must exist before any script can run. The skill makes Claude responsible for checking `python3 --version` / `python --version` and, on failure, installing Python with the host's native package manager. On Windows the command is:

```
winget install -e --id Python.Python.3.13 --silent --accept-source-agreements --accept-package-agreements
```

If the current shell still cannot find `python`, the owner closes and reopens the terminal, because Windows updates PATH only in new shells.

**Getting esptool.** At startup, `onboard.py` runs a preflight check, finds the flashing tool absent, and asks whether to install it. Pressing Enter or typing `Y` runs this and verifies the install:

```
python -m pip install --user esptool
```

In a venv the `--user` flag would be omitted, and with piped stdin or in CI the script would print the command as a hint without prompting.

**Checking the driver.** The Cardputer-Adv is a native-USB ESP32-S3 board. It enumerates as a composite USB-CDC device using Windows' in-box drivers, as do the Cardputer and CoreS3, so nothing more is installed. Had the board been a Basic, Fire, Core2 or StickC, which use a UART bridge, the owner would install the CH9102 USB-UART driver manually, since WCH publishes no winget manifest.